**Getting alerted when cloud credentials fail to load**

Jonas, a site reliability engineer, keeps returning to Claude Code to find that work stalled because his cloud credentials could not be loaded. He wants a message for that specific problem rather than for every error.

A Claude Code hook on the `StopFailure` event fits, because its `matcher` filters on error type. He matches `cloud_credential_error`:

```json
{
  "hooks": {
    "StopFailure": [
      {
        "matcher": "cloud_credential_error",
        "hooks": [
          { "type": "command", "command": "/path/to/alert.sh" }
        ]
      }
    ]
  }
}
```

This error type requires Claude Code v2.1.267 or later, and Azure credentials need v2.1.317 or later. Other types he could match include `rate_limit`, `authentication_failed`, `oauth_org_not_allowed`, `account_on_hold`, `billing_error`, `invalid_request`, `model_not_found`, `server_error`, `max_output_tokens`, and `unknown`. To combine several on this event he separates them with `|`, since a comma makes the matcher a regular expression.